A support analyst receives a ticket claiming that an AI assistant invented a number, and she must decide where to look first. Rocket Money's experience with Rowan, its financial assistant built on Claude models including Haiku 4.5, Sonnet 5 and Opus, is one data point. Chase Adams, VP of AI Engineering, told Anthropic in a Q&A: "We haven't had any meaningful hallucination patterns with our beta users so far." A hallucination here means the model making something up. Adams added that when someone thinks they have found one, it turns out to be a data problem under the hood. His claim covers Rowan's beta users up to the time of the interview. For the analyst, it is a reason to check the underlying data as well as the model.